# How to verify a managed Claude Desktop device in Claude for Government

After an agency delivers its Claude for Government configuration to computers as device policy, an administrator should test one managed device. The check has two halves, one before sign-in and one after.

**Before signing in**

1. Open Claude Desktop and look at the sign-in screen. A correctly managed device offers **Sign in with your organization** and hides the claude.ai option.
2. Open the Help menu and get a diagnostic report. The report shows the configuration that the app loaded.

When **Sign in with your organization** does not appear, the configuration never reached the app. Confirm in your device management console that it was delivered, read the diagnostic report, and fix what you find. Then fully quit Claude Desktop and reopen it.

**After signing in**

3. Sign in as a test user who has a seat tier. The admin view of the web portal lists each member's role and seat tier under People, on the Users page.
4. Send a message, and confirm that Claude replies.
5. Open the model picker, the list of models that the user can choose from, and confirm that it shows that user's models.
6. If you set a banner on the portal's Config page, confirm that it appears in the app.

An empty model picker at step 5 does not point to the device, because nothing is wrong with its configuration in that case. Ask an organization owner to check the user's seat tier and the models in that tier, and restart Claude Desktop afterward.